A `WindowsSandboxError` with code `backend_unsupported` from `initialize()` in the Anthropic Sandbox Runtime (srt) is what a caller gets when the MXC backend was chosen and cannot run the configuration on that host. srt does not switch to the other backend on its own, and the next step is left to the caller. On Windows the cross-platform `filesystem` and `network` blocks still apply, and Windows-only settings go in a `windows` block. The backend choice there is `windows.backend`, whose values are `'srt-win'` (the default) and `'mxc'`.